# Code review: MCP variables in a `claude -p` script

The script under review runs Claude Code in non-interactive mode against an HTTP Model Context Protocol (MCP) server that is slow to answer.

```bash
MCP_TOOL_TIMEOUT=1800 \
MCP_TIMEOUT=60000 \
CLAUDE_CODE_MCP_AUTO_BACKGROUND_MS=30000 \
claude -p "Summarize last night's failed jobs"
```

**`MCP_TOOL_TIMEOUT=1800`.** The author meant 30 minutes, but the unit is milliseconds, so this allows 1.8 seconds. Use `1800000`. The variable limits tool calls across servers, and removing it would leave a limit of about 28 hours.

**`MCP_TIMEOUT=60000`.** HTTP, SSE, and claude.ai connector servers already get 60 seconds to start responding to each request. More time requires a value above `60000`, either here or in the server's `timeout` field.

**`CLAUDE_CODE_MCP_AUTO_BACKGROUND_MS=30000`.** This lowers the two-minute threshold at which a long MCP call becomes a background task. Calls in non-interactive mode, however, aren't backgrounded unless `CLAUDE_AUTO_BACKGROUND_TASKS` is `1`. Even with that set, these calls stay in the foreground: subagent calls (apart from an MCP task in the cloud), calls to IDE servers, and calls with an elicitation dialog open, until it is closed. Calls from code in Code Mode still wait up to ten minutes despite a lower threshold.

Suggested version, if backgrounding is wanted:

```bash
MCP_TOOL_TIMEOUT=1800000 \
MCP_TIMEOUT=120000 \
CLAUDE_AUTO_BACKGROUND_TASKS=1 \
CLAUDE_CODE_MCP_AUTO_BACKGROUND_MS=30000 \
claude -p "Summarize last night's failed jobs"
```

For the opposite goal, `CLAUDE_CODE_MCP_AUTO_BACKGROUND_MS=0` disables MCP call backgrounding, and `CLAUDE_CODE_DISABLE_BACKGROUND_TASKS=1` disables it along with background commands.